An instructor at a coding bootcamp is planning a weekly workshop on building with language models and wants one hands-on topic per meeting. He wonders how many weeks a single published collection could fill.

The Capabilities section of the Claude Cookbooks, found in the `capabilities` directory of anthropics/claude-cookbooks on GitHub, lists seven guides:

1. Classification with Claude
2. Retrieval Augmented Generation with Claude
3. Retrieval Augmented Generation with Contextual Embeddings
4. Summarization with Claude
5. Text-to-SQL with Claude
6. Knowledge Graph Construction with Claude
7. Content Policy Enforcement with Claude

At one guide per meeting, that gives him seven weeks. Two of the seven concern retrieval-augmented generation (RAG), a way of giving Claude domain-specific knowledge: one builds a RAG system from scratch, and the other teaches a technique for improving such a system. Each guide is self-contained, so he can choose the order.